**Can I decode a `uprof_` ID to get my customer's details back out?** Also, should I regenerate it periodically? I inherited a Claude API integration and I'm unsure how these IDs work.

**Answer:** There is nothing to decode. A `uprof_` ID identifies a user profile, the record that lets Anthropic attribute requests to one of your end customers. The ID is opaque and holds none of the details that you supplied when creating the profile.

Regenerating isn't part of the pattern either. You call `POST /v1/user_profiles` once for each end customer, take the `uprof_` ID from the response, and send that same ID on every request you make for that customer.